The argument `fallbacks="default"` asks for server-side fallback in a Claude API request made with the Python SDK. Server-side fallback is a beta feature that retries a refused request on another model in the same call, so the request goes through `client.beta.messages.create` with the beta header in `betas`. Adding `stream=True` returns events to iterate over.

```python
client = anthropic.Anthropic()

stream = client.beta.messages.create(
    model="claude-opus-5-6",
    max_tokens=1024,
    fallbacks="default",
    messages=[
        {"role": "user", "content": "How do I prevent buffer overflows in C?"},
    ],
    betas=["server-side-fallback-2026-07-01"],
    stream=True,
)

for event in stream:
    print(event.type)
```